**`userContentRendererUrl` in Claude Desktop on 3P**

`userContentRendererUrl` is a managed-configuration key for Claude Desktop on 3P, the third-party mode of the desktop app. It holds a string: the HTTPS origin of the server that artifact previews and file previews load from. The app lists it under the name "Artifact preview iframe origin" in the Connection category. The key has been supported since version 1.24012.0. An administrator who leaves it unset gets the default, in which previews load from www.claudeusercontent.com.